**Curious about the mechanics. When the Claude API holds back streamed tool input, is it waiting on the whole response or on something smaller?**

Something smaller: the unit is one parameter. By default, the Claude API emits no `input_json_delta` event for a tool-input parameter until that entire parameter has been generated and validated. The delay that you notice therefore depends on how large the parameter is. An input like `{"location": "Paris"}` is so short that the buffering is invisible. A 20K-token parameter, such as a long file body, leaves a multi-minute silent gap on the stream. Setting `eager_input_streaming: true` on a user-defined tool turns the buffering off for that tool, and it suits only clients that can handle invalid JSON.